**Q: Hard numbers from Prosper Global's Claude pilot as a whole?**

Prosper Global, a humanitarian organization running more than 200 programs across 30+ countries, ran a midline survey of its Claude pilot that covered 42 users across 13 teams. The survey found an average time reduction of 88% across tracked tasks. Prosper Global also reported saving more than 540 hours in a single month across 29 tracked tasks, and 98% of the surveyed users reported faster workflows. These figures describe the 13-team pilot, and they appear in the Claude for Nonprofits case study on Prosper Global.